Ammad Baig, Director of Enterprise Data & AI Services at Precision Medicine Group, described Maia, Matillion's Claude-powered AI assistant, in Anthropic's Matillion case study. "Maia handles everything from legacy ETL migrations to building production-ready pipelines at machine speed, with logic quality we can trust," he said. "It's fundamentally accelerating our workflow while reducing manual overhead." ETL stands for extract, transform, load.